**Is an MCP auth failure final for the session?**

It is not. When an invalid vault credential causes authentication to an MCP (Model Context Protocol) server to fail, the Claude Managed Agents session gets another try. The retry is tied to a change of session state: it happens the next time the session leaves idle and starts running again. In event names, that is the transition from `session.status_idle` to `session.status_running`.